**Step one for a new Skill: "complete a task without a Skill"**

"Complete a task without a Skill" is the opening step in creating an Agent Skill with Claude. The developer solves a problem through normal prompting with Claude A, the instance that will later help write the Skill. During the work the developer naturally supplies context, states preferences and shares procedural knowledge. Paying attention to what gets supplied again and again reveals the reusable pattern, which is the context that would help with similar future tasks.